**Q: I ported my message loop from Python to TypeScript and kept `message.content`. Shouldn't the two SDKs be identical here?**

The message structure differs between the two Claude Agent SDKs. Python exposes content blocks directly at `message.content`. In TypeScript, the `SDKAssistantMessage` type wraps the Claude API message, which puts the blocks one level deeper, at `message.message.content`.

Python:

```python
if hasattr(message, "content") and message.content:
    for block in message.content:
        print(block)
```

TypeScript:

```typescript
const msg = message as any;
for (const block of msg.message?.content ?? []) {
  console.log(block.type);
}
```

The difference matters for any code that inspects blocks, such as a check for the `tool_use` block that marks a subagent invocation.